**What's the `x-hardening` block at the top of the MCP tunnel `docker-compose.yaml` for Claude Enterprise?**

It is a shared set of container settings. The reference Compose file defines three services, `setup`, `mcp-proxy` and `tunnel-client`, and each one pulls the block in with `<<: *hardening`.

```yaml
x-hardening: &hardening
  user: "65532:65532"
  read_only: true
  security_opt:
    - no-new-privileges:true
  cap_drop:
    - ALL
  logging:
    options:
      max-size: "10m"
      max-file: "3"
```

All three services therefore run as user and group 65532, are read-only, set `no-new-privileges:true`, drop all capabilities, and use the log options `max-size: "10m"` and `max-file: "3"`. The file is a reference deployment, which you adapt to your organization's security requirements.